Docstrings in the Anthropic TypeScript SDK document each method, each request parameter and each response field, and most modern editors show them on hover. The SDK, which is the `@anthropic-ai/sdk` library for the Claude API, also includes TypeScript definitions for all request parameters and response fields. `Anthropic.MessageCreateParams` and `Anthropic.Message` are examples of those definitions.